A login that changed or ended while Claude Code was waiting at a usage limit led to a notice and nothing being sent, starting with version 2.1.326 on November 16, 2026. The automatic continuation halted at that point and did not go ahead. This behavior belonged to the option named "Continue automatically at usage limit".